**Checking a machine before building an MCP weather server in Ruby**

Before writing any code for a Ruby weather server that speaks the Model Context Protocol (MCP), confirm two minimums. The interpreter must be at least Ruby 3.4, and typing `ruby --version` in a terminal shows what is installed. The protocol library must be at least version 1.6.0, and that library is the Ruby MCP SDK. Both minimums apply to the Ruby edition of the "Build an MCP server" tutorial in MCP docs version 2026-07-28.